The pulse day record contract in the claude-for-manufacturing plugin puts all writing on the producer, which is step 3 of the `morning-plant-pulse` skill. That producer writes every field at emit time, taking the values from the report it has just computed. Readers of the record, such as the Operations Command Center dashboard's trend panel and the next pulse run, add nothing to it later.